Findings about groups do not automatically describe any single member, because a trend in aggregate data may not apply to individuals. An analysis that moves from a group-level result to a claim about one case therefore needs care. Claude is given this caution by the statistical-analysis skill in the data plugin that Anthropic publishes at anthropics/knowledge-work-plugins, which says to "Be careful about applying group-level findings to individual cases".